A call-center outsourcer on Claude Enterprise has a shared request builder that appends "skip removed staff" to every analytics query. The per-person cost query works, but the cost-by-product query fails with a 400 error.

In the Usage and Cost Analytics API (beta; `/analytics/usage` and `/analytics/cost`), `exclude_deleted_users` requires `group_by[]=actor`. A request that sets it without that grouping returns a 400 error. The builder should add the parameter only when `actor`, the identity behind each request, is among the groupings.

Its effect is also narrow. It drops only rows whose `actor` is a user with `deleted: true`. Rows for other identities stay, and so do rows with `actor: null`. To list current staff and nothing else, the developer combines `exclude_deleted_users` with this grouping and filter:

```
group_by[]=actor&actor_types[]=user_actor
```